Four people maintain a wedding-planning chat built on the Claude API. One picks the model, one edits the standing instructions, one writes the vendor-lookup tools, and one handles stored conversations. When prompt caching stops saving money, nobody knows whose part to inspect first.

Cache diagnostics sorts this out, because it compares two consecutive requests and can place a divergence in one of four areas:

- the model
- the system prompt
- the tools
- the message history

To get that answer, the team sends the `diagnostics` object with every request and sets `diagnostics.previous_message_id` to the `id` of the previous response (`null` on the first turn). The response's `diagnostics` object describes the first point of divergence, so the person who owns that area can start on the root cause.